**Q: My plugin's language server needs an environment variable, some startup options, and a specific workspace directory. Can Claude Code pass those along? I'd also like to stop its diagnostics from appearing after each edit.**

All of that is covered by optional fields in the server's config under `lspServers` in `plugin.json`:

| Field | Purpose |
| :- | :- |
| `args` | Arguments passed to the server |
| `env` | Environment variables for the server process |
| `initializationOptions` | Options sent in the initialize request |
| `settings` | Settings sent by `workspace/didChangeConfiguration` |
| `workspaceFolder` | Workspace folder path for the server |
| `diagnostics` | Whether to push diagnostics into context after edits |

`diagnostics` defaults to `true`, so set it to `false` to keep diagnostics out of the context after edits. Spell each field name exactly, because an unknown key fails validation. `command` and `extensionToLanguage` remain required.